**Sending `tools` in an update request**

`tools` (`Tools` in C# and Go) is overwritten whole each time you update it on Claude Managed Agents (beta). The array in your request becomes the complete tool list, with nothing merged from the earlier one. This is true for an agent update and equally for an update to an existing session, which must be `idle` at the time. Include the built-in toolset, MCP toolsets and custom tools you intend to keep, even those you are not changing.